**Getting Claude to open a picker instead of guessing an ID**

When an MCP app offers a picker widget, Claude may guess an ID unless it knows the picker exists. Anthropic's build-mcp-app skill traces this to what Claude can see: while choosing a tool to call, it has only the tool description to go on. A phrase like "Opens an interactive picker" in that description is, by the skill's account, what leads Claude to use the tool. Hence the skill's rule, in the mcp-server-dev plugin, that every tool with a widget must name that widget in its description.